**Quarterly performance reports to send to clients: which part of Meeting Prep Agent does that?**

That is client-report. Within the Meeting Prep Agent plugin on the Claude marketplace, the client-report component generates professional performance reports written for clients to read. Its listing names three kinds of content: portfolio returns, allocation breakdowns and market commentary. The reports are described as suitable for quarterly or annual distribution, so the same component serves a year-end report as well as a quarterly one. One of the phrases that triggers it is "client report".